**`usage.iterations`: a two-attempt example**

`usage.iterations` breaks token use down by attempt when server-side fallback (Claude Messages API, beta) reruns a refused request. One sample response has two entries.

| `type` | Model | Input tokens | Output tokens |
|---|---|---|---|
| `message` | `claude-opus-5-5` (declined) | 535 | 0 |
| `fallback_message` | the fallback model | 412 | 264 |

The top-level `usage.input_tokens` is 412 and `usage.output_tokens` is 264 in that response, matching the `fallback_message` row.